# Recipe: converting a Safety Cases sample for Claude Models on Google Cloud (Anthropic managed)

Sample code for the Safety Cases API is written for the Claude API. It targets `https://api.anthropic.com` and presents Claude API credentials. This recipe adapts such a sample for Claude Models on Google Cloud (Anthropic managed), where the API, a part of the Compliance API for cases that Anthropic sends your organization, is in beta. Callers on Claude Platform on AWS make the same kind of substitution with their own credentials and base URL.

**You need**

- the Compliance API turned on
- Google Cloud credentials
- the IAM permissions for Safety Cases, which `roles/claude.admin` includes

Those permissions apply across every workspace, so grant them to few callers.

**Method**

1. Take out `https://api.anthropic.com` and put in your platform's base URL, in the form *without* the workspace.
2. Add the API path to the end. For the list of cases, that is `/v1/compliance/review/cases`.
3. Replace the Claude API credentials with your Google Cloud credentials.
4. Leave the `anthropic-version` header in place. It goes on every request to this API, on any platform.
5. List your Safety Cases.

**How to tell it worked.** A 200 response shows that the caller can list cases. Don't read an empty list as a failure, because the status code is the signal.

**Conditions of use.** Enterprise Frontier Safeguards, which the Safety Cases API belongs to, is in beta. It is available under your agreement with Anthropic, for example the Commercial Terms of Service, the Service Specific Terms, and the Internal use only terms.